**Q: Which search engines work with the Claude Desktop on 3P web search connector? Can I skip choosing one?**

You have to choose. When an entry in the `managedMcpServers` key has `server` set to `websearch`, which enables the bundled web search connector, its `provider` field is required. Four values are accepted: `brave`, `tavily`, `exa` and `custom`.

```json
{
  "name": "web-search",
  "server": "websearch",
  "provider": "tavily",
  "headersHelper": "/opt/example/search-auth.sh"
}
```

Brave, Tavily and Exa each need an auth header, and the API key for it should come from the `headersHelper` script. If your search service is none of those three, pick `custom` and give its POST endpoint in `customUrl`.